**I just cloned the Agent SDK workshop. Is it going to touch any live systems when I run the agent?**

The tools won't. In the Claude Agent SDK workshop (the `anthropics/agent-sdk-workshop` repository), every tool is a mock that reads static JSON. The `search_knowledge_base` tool, for example, loads `knowledge_base.json` and matches your query against article titles; it never contacts a real wiki. A tool here means a Python function that the agent can call to fetch data or perform an action. The mocks are a starting point: any one of them can be swapped for a real integration by rewriting the function so that it calls a real API in place of reading the JSON file.